**How to Add and Manage a Rule with the Hookify Plugin**

These steps use Hookify, a Claude marketplace plugin for setting rules on Claude's behavior. They cover creating a rule in plain language, checking that it is active and turning it off or on.

**Step 1: Pick the behavior and the response.** Hookify rules either warn about an unwanted behavior or block it. Typical targets include dangerous bash commands, hardcoded credentials and debug code in production files.

**Step 2: Describe the rule to `/hookify`.** Type the command followed by an instruction in natural language. This instruction asks for a warning about a dangerous shell command:

```
/hookify Warn me when I use rm -rf commands
```

This one concerns TypeScript files:

```
/hookify Don't use console.log in TypeScript files
```

**Step 3: Keep working.** Claude does not need to be restarted, because changes to Hookify rules take effect immediately.

**Step 4: Review the active rules.** The following command shows which rules are active:

```
/hookify:list
```

**Step 5: Enable or disable rules.** Interactive management is handled by a separate command, which lets you switch individual rules on or off:

```
/hookify:configure
```

A change made here is also applied right away, with no restart.

**If something is unclear.** The plugin includes a `/help` command, which gives help with Hookify itself.